**Q: When a Clinical Trial Forecast report makes a big claim, what backing should I find next to it?**

The style guide of Anthropic's Clinical Trial Forecast skill requires every headline claim to be set in its evidence and in real-world examples. That means the primary source with its exact figure and condition, plus 2–3 named trials or programs, with ids, that actually did this or showed this number. The guide frames the reader's first questions as "is that real? have others done it? could this be a misread?". The report text answers the first two. The third is handled by the verification pass rather than in the prose.